# How to get PR Steward running on another service's bot pull requests

These steps apply to PR Steward in Claude Code on github.com. They don't help on GitHub Enterprise Server or on pull requests that `claude[bot]` opened, where you fix failing checks yourself.

1. **List the bot.** PR Steward takes on a pull request from another service's bot only if the bot appears in the `steward:` block of the repository's `.claude/skills/steward/SKILL.md` file.

2. **Allow for a delay on a first block.** If the repository had no `steward:` block and you added one less than an hour ago, wait up to an hour before you comment `@claude steward`.

3. **Check the repository's Steward setting.** When it is **Manual**, ask an Owner of your Claude organization to change it to **On**. Tell them the side effect: **On** also starts PR Steward on eligible pull requests that people open.

4. **Check the author filters.** If **Runs for** is **Listed users only**, the bot's login must be among the listed users. The login must also be absent from **Excluded users**. An Owner makes either change.

5. **Start it with a comment.** After the settings change, post this from an account with write access:

```
@claude steward
```

6. **Go back to older pull requests.** One that was already open when you listed the bot or set the repository to **On** isn't picked up automatically if nobody has pushed to it, reopened it, or marked it ready for review since. Comment `@claude steward` on it, or have the bot push again so that the checks rerun.